A paralegal named Tomás has agreements arriving in different forms: one is a PDF on his laptop, one sits in Google Drive, and one was typed into an email. He wonders whether he must convert them before asking for a check.

He doesn't need to. The `/commercial-legal:review` skill in Anthropic's Commercial Counsel plugin accepts a file path, a Drive link, a CLM ID or pasted text:

```
/commercial-legal:review vendor-msa.pdf
```

```
/commercial-legal:review https://drive.google.com/file/d/ABC123
```

```
/commercial-legal:review
[paste agreement text]
```

If nothing is supplied, the skill tells Claude to ask for the agreement. The skill is also meant to apply when a user attaches an inbound agreement or says something like "review this contract", "check this MSA", "is this NDA okay" or "look at this SaaS agreement".